**Q: I've done QA for years and have always treated human review as the gold standard. Why wouldn't I have people grade every answer when evaluating Claude models?**

You are right about quality: human grading, where a person reads each answer, gives the best quality of the three methods. It is also slow and costly, which is why Claude Academy's Introduction to Evals course ranks it last, behind code-based grading and an LLM judge (a second model that decides whether an answer is right). An eval gets run again and again, so its everyday grading has to work without a person.

People still have a place. They are the right graders for specialized, high-stakes work and for answers that come down to judgment.